Chunking, in the Claude API's citations feature, is the division of document contents that sets the minimum granularity of a citation, that is, the smallest unit Claude can cite. With sentence chunking, that unit is one sentence. Claude can cite a sentence alone, or it can chain several consecutive sentences together to cite a paragraph or a longer passage.